**Is "switch to Claude's 1-hour cache at 1 pause in 20" the exact crossover point? And is it only valid for Sonnet?**

It's deliberately on the safe side. Worked out from token counts, the break-even between the 5-minute and 1-hour prompt cache is about 1 paused turn in 30 on Claude Sonnet 5.5 and Claude Opus 5.5, where "paused" means a gap of 5 minutes to an hour. In Anthropic's Sonnet 5.5 measurements, the two durations cost about the same at 1 in 20, within run-to-run variation, and the 5-minute setting cost 54% more at 1 in 10.

Other models land in the same range by price. All current models share the same cache-write multipliers, and although cache read prices differ by model, none exceeds a tenth of the input price.